While wiring a language-tutoring service on Azure to Claude, a developer creates a directory entry to stand for the Claude API and tries to name it `https://api.anthropic.com`. Microsoft Entra refuses the name.

That entry is the token audience for Workload Identity Federation (WIF): the app registration that Azure workloads request Entra tokens for before exchanging them for an Anthropic access token. Entra limits `https://` identifier URIs to verified domains of the tenant itself, so most tenants cannot register a URI like `https://api.anthropic.com`.

The format to use is `api://<APP_ID>`, where `<APP_ID>` is the registration's client ID. Entra accepts it everywhere. With that ID in the `APP_ID` shell variable, the update is:

```bash
az ad app update --id "$APP_ID" \
  --identifier-uris "api://$APP_ID" \
  --set api.requestedAccessTokenVersion=2
```

The same command also requests v2.0 access tokens for the audience.